**I'd like my MCP client to reject odd-looking tool names. Can I just invent my own stricter naming rule?**

Validation is allowed, but base it on the published format. The Model Context Protocol (MCP) specification defines a format for tool names, and a client can validate names against it. The condition runs the other way too: a tool name that conforms to the specified format should not fail validation by an MCP client.

A homemade rule that is stricter than the specification would turn away names that are valid, which goes against that guidance. If you add a check to your client, make sure it accepts every name that the specified format accepts.